After switching a batch-processing job to call Claude through a Google Cloud project, a developer may look for last month's batches and come up empty. They still sit in the company's earlier Anthropic organization, along with its files, skills and Managed Agents resources. The same split explains why familiar workspaces, Console settings and any Zero Data Retention arrangement are missing. The cause is the new, separate Anthropic organization that setup of Claude Models on Google Cloud (Anthropic managed) creates.